The `self_hosted` environment type in Claude Managed Agents keeps the agent loop at Anthropic and assigns a list of security tasks to the customer. You harden the container, for example by running as non-root, using a read-only root filesystem and dropping capabilities. You restrict the sandbox's egress. You hold and rotate `ANTHROPIC_ENVIRONMENT_KEY`, the key to the environment's work queue. The process that executes tools needs least privilege, which you arrange, and log retention and redaction are yours to set.

```python
environment = client.beta.environments.create(
    name="self-hosted", config={"type": "self_hosted"}
)
```